Borrowing another profile for a quick `models list` call in the Claude Platform `ant` CLI leaves later commands on the active profile, whichever of two forms is used. The choice matters in a shell that exports `ANTHROPIC_API_KEY` or `ANTHROPIC_AUTH_TOKEN`. There, `ANTHROPIC_PROFILE=other-ws ant models list` loses out, because the exported credential outranks it. In the latest `ant`, provided no key or token is piped in, the form that disregards those variables is the flag: `ant --profile other-ws models list`.